`claude mcp get` is a Claude Code command that shows details of an MCP server. In version 2.1.285 its output changed for stdio MCP servers that plugins provide: the command, the arguments and the environment values are hidden. The names of the environment variables still appear, so a user can see which variables exist but not their values.